A maintainer has inherited a sales team's Windows meeting app and is asked to work on its AI features. While browsing the Zoom getters, he finds two that sound related and wonders what separates them.

The Zoom plugin's architecture guide, in Anthropic's knowledge-work-plugins repository, lists both for the Zoom Windows Meeting SDK. AI Companion features use `IMeetingAICompanionController`, a controller object obtained from the meeting service (`IMeetingService`):

```cpp
IMeetingAICompanionController* aiCtrl = meetingService->GetMeetingAICompanionController();
```

The other getter, `GetMeetingSmartSummaryController()`, covers smart summary and is marked deprecated in the guide's controller list, which is dated to SDK v6.7.2. The AI Companion getter carries no such mark and is described there as "AI features". If the inherited code calls `GetMeetingSmartSummaryController()`, he should record that it depends on a deprecated getter.